Wen keeps her company's servers in its own data center, but one API key lives in Google Cloud Secret Manager. The machine that serves Claude Code sessions has no attached Google account, and she has been copying the key over by hand.

The self-hosted Agent Proxy can read Secret Manager itself once it has a Google Cloud identity. On a machine outside Google Cloud, that identity can come from a credential file. Wen sets the `GOOGLE_APPLICATION_CREDENTIALS` environment variable for the proxy to the file's path:

```bash
GOOGLE_APPLICATION_CREDENTIALS=/path/to/credential-file.json
```

The file should give the proxy a service account, not a person's sign-in. A clean startup proves nothing about the file, because the proxy starts even with a bad one. Wen sends a test request to confirm that the credential works.